**Q: I've worked with plenty of REST APIs, so I'm assuming that updating a federation rule in the Claude API is a PATCH or PUT on the rule's URL. Correct?**

The URL is right but the method is not. In the Claude API, you update a federation rule with **POST** to the rule's own path, and you retrieve it with **GET** on that same path:

```
GET  /v1/organizations/federation_rules/{federation_rule_id}
POST /v1/organizations/federation_rules/{federation_rule_id}
```

Replace `{federation_rule_id}` with the ID of the rule you want. Fetching and updating both require an OAuth access token with the `org:admin` scope, obtained from `ant auth login --scope org:admin` or a workload identity federation rule. Neither endpoint accepts an Admin API key.